On a tightly firewalled office network, a game developer gets normal answers from Claude Code through the studio's LLM gateway, the proxy set in `ANTHROPIC_BASE_URL`. Yet typing `/fast` returns `Fast mode unavailable due to network connectivity issues`, which puzzles him because the network is clearly carrying his prompts.

Inference requests and the fast mode availability check take different routes. The check goes straight to `api.anthropic.com` and ignores `ANTHROPIC_BASE_URL`. If the firewall blocks direct outbound traffic, the check fails while prompts keep flowing through the gateway.

He has two ways out. His network team can allowlist `api.anthropic.com` if egress is blocked, or he can set one of Claude Code's fast mode skip variables.